An IT administrator, Graham, looked after a mixed fleet of Mac and Windows laptops. He already handled other software's policies through each operating system's native configuration store and wanted to deliver the organization's Claude Code policy the same way.

Managed settings are the Claude Code settings that an organization sets for its users, and Claude Code 2.1.51 (February 24, 2026) added two ways to deliver them. On macOS, managed settings could be set via a plist. On Windows, they could be set via the Windows Registry. Graham could therefore use a plist for the Macs and the Registry for the Windows machines. Since support arrived in 2.1.51, he first had the team confirm with `claude --version` that their laptops were running that version or a newer one.